Priya, a landscape architect, notices "Function Health" in Claude's connector list and wonders whether the data behind it would be broad enough for her questions about thyroid and nutrient levels, or whether it covers only a basic panel.

Function is the lab testing service that the connector links to Claude. It includes 160+ lab tests per year to monitor 1,000+ diseases and to help uncover possible causes of unexplained symptoms. The tests cover heart, hormones, thyroid, liver, kidneys, toxins, nutrients, inflammation, autoimmunity, immunity and more, so both of Priya's areas are among them.

The connector is meant for Function members, and it is available to Claude Pro, Max, and Ultra users in the United States. As a member on one of those plans, Priya could view her results and ask about them in Claude, which does not provide diagnoses.